A grant-finding service for nonprofits wants Claude to visit only a dozen funder websites. The developer wrote that list into the system prompt, yet logs show one link redirecting to an unknown domain and another request aimed at an address on the office network.

With the browser use tool (`browser_toolset_20260801`), the browser runs in your environment and the Claude API doesn't filter the URLs Claude opens, so the restriction has to be enforced on your side. Build a domain allowlist, meaning the set of hosts the browser may reach, and apply it in two places. Enforce it at the network layer, and re-check it in your handler for the `navigate` member tool after redirects, since an approved link can end on a different host. Also block loopback, link-local, and private address ranges unless the task needs them. Reading public funder sites doesn't.